A hobbyist runs a community forum for birdwatchers and wants members to log in with their Claude accounts. Her worry is that only people who belong to a Claude organization could get in, which might shut out many casual members.

Sign in with Claude, a beta feature of Claude Platform, doesn't impose that requirement on a basic request. When a sign-in asks only for the account identifier, email address and name, the user doesn't need a Claude organization.

One exception applies: if the app is limited to the developer's own organization, that exemption no longer holds. For an open forum, she should ask for nothing beyond those three details and not limit the app to her organization.